**Q: I work on drug safety. Does Claude Science have anything built in for pharmacogenomics or adverse events?**

Claude Science, Anthropic's agentic research app, has two pharmacology and safety skills. A skill here is a pre-built Python package that, if enabled, lets Claude write and run queries against a scientific database.

The first is `clinpgx-database`, which queries ClinPGx (PharmGKB). Use it for pharmacogenomic questions: gene–drug interactions, CPIC dosing guidelines or allele function. The second is `fda-database`, which searches openFDA. It covers adverse event reports, recalls, drug labels, device 510(k)/PMA records and UNII identifiers. A question about a CPIC dosing guideline goes to `clinpgx-database`, while a search for adverse event reports or a recall goes to `fda-database`.